A developer making a coding-interview practice site plans to write a throwaway program just to put one question to an agent in a session that is already open. A single shell command does the job.

In Claude Managed Agents, a user's words reach a session as an event of type `user.message`. The `ant` CLI sends it with `ant beta:sessions:events send`:

```bash
ant beta:sessions:events send \
  --session-id session_01JZCh78XvmxJjiXVy3oSi7K \
  --event '{type: user.message, content: [{type: text, text: "Summarize the benefits of type safety in one sentence."}]}'
```

`--session-id` takes the `id` that `ant beta:sessions create` returned. The `--event` value sets `type` to `user.message` and holds a `content` list, here a single block whose `type` is `text` and whose `text` is the question. Once the agent has replied, `ant beta:sessions:events list` shows the answer.